**Someone told me Security Guidance has well over 200,000 installs. True?**

Yes. The Claude marketplace listing for the Security Guidance plugin, at claude.com/marketplace/plugins/security-guidance, showed 241,800 installs. That number is the listing's own install count for the plugin, which provides security review for Claude-generated code. The same listing describes what those installs get: pattern-based warnings on edits, an LLM-powered diff review on Stop, and an agentic commit reviewer for injection, XSS, SSRF, hardcoded secrets, and 25+ other vulnerability classes.